**Three ways to keep a plugin from tracking HEAD in `bump-plugin-shas`**

The `bump-plugin-shas` GitHub Action in anthropics/claude-plugins-community moves the pinned SHA of each external marketplace plugin to upstream HEAD by default. Three controls change that, and they serve different cases.

| Control | Entry has a SHA? | Effect |
|---|---|---|
| `sha-exempt` | No | The name is skipped |
| `freeze-shas` | Yes | The pin is held at its current `source.sha` |
| `releases-only` | Yes | The pin follows published GitHub releases |

**`sha-exempt`** is for plugins that are deliberately unpinned. Without the listing, the nightly run re-pins them. The `validate-plugins` action uses the same list.

**`freeze-shas`** is a hard hold on a pinned plugin, for example a security freeze pending an upstream fix-forward. Bumping resumes when the name is removed. A frozen entry keeps its SHA, whereas an exempt entry has none.

**`releases-only`** is a list inside the JSON file named by the `tracking-config` input. A listed entry still bumps automatically, but only once the developer cuts a release. The new pin is the commit that the tag of the latest published release points at, using `releases/latest`, which covers non-draft, non-prerelease releases only; annotated tags are dereferenced. For a `path:` subdirectory entry, the release is that of the whole source repository. The option works for github.com sources only, so a flagged GitLab or Bitbucket entry is skipped with a warning and its pin never advances. These bumps are forward-only: a "latest" release that is not ahead of the current pin, as with a chronological back-patch or a deleted release, is refused.

When a name is both frozen and listed as `releases-only`, `freeze-shas` takes precedence and the entry stays frozen.